**Q: I work at a reseller and want to pull our Zoom invoices and billing PDFs programmatically. What does the Commerce API offer for that?**

The Billing tag of the Zoom Commerce API has three operations, and all three use GET. The Commerce reference in the partner-built Zoom plugin (anthropics/knowledge-work-plugins) lists them as:

```
GET /commerce/billing_documents
GET /commerce/billing_documents/{documentNumber}/document
GET /commerce/invoices/{invoiceNumber}
```

The first is `getAllBillingDocs`, which gets all billing documents for a distributor or a reseller. The second is `downloadBillingDoc`, which gets the PDF document for the billing document ID. The third is `getInvoiceDetail`, which returns detailed information about a specific invoice for a distributor or a reseller.